Every time a Claude Desktop release brings a new admin setting, Amara, who manages endpoints at a logistics company, files a ticket asking the server team to upgrade the Claude apps gateway first. She assumes the gateway must know a key before she can place it in a policy's `desktop` block, the part of `gateway.yaml` that sets Claude Desktop settings directly.

On recent gateways that ticket is usually unnecessary. With Claude Code v2.1.295 or later on the gateway server, most keys from a newer Claude Desktop release need no gateway upgrade. With v2.1.321 or later, the same holds for most new sub-keys inside a key the gateway already knows. "Most" is not all: a new choice in a known key's fixed list of values still fails at boot, as does a likely typo. Amara can test the policy before deploying to see whether her change passes.